**Settings > Account in Claude shows "Contact support," no delete button. Now what?**

When Claude displays "Contact support" instead of a "Delete account" button, you need to reach out to the Support team and request assistance with deleting the account. They handle it in place of the usual route, where you click "Delete Account" on that page and follow the prompts yourself.

Before you ask, remember that account deletion is permanent and removes access to saved chats, so export your Claude data if you want to keep it. If you're closing the account to move to a different email address, cancel any Pro or Max plan and have your phone number unlinked before the deletion.